**I keep hearing "digital twin" in supply chain meetings. Someone said Optilogic gives you one through Claude. What does it consist of, and is it only for long-range planning?**

It is not limited to long-range planning. According to its Claude Marketplace listing, Optilogic lets users work with a live digital twin, meaning a model of their current supply chain. The twin is powered by agentic AI that combines three methods: mathematical optimization, simulation and demand modeling. Optilogic says this supports decisions "across the full horizon." At the short end, that horizon includes day-to-day operational response. At the long end, it includes network, transportation, inventory and production strategies. Both an immediate operational question and a long-term strategy question therefore fall within the scope that Optilogic describes.